# How the Anthropic Cyber Defender Program Requirements are organized

The Anthropic Cyber Defender Program Requirements govern organizations approved to offer managed services or constrained products through the Cyber Verification Program (CVP). Version 1.0 has an effective date of November 16, 2026. The requirements supplement the Anthropic Cyber Defender Partner Addendum. Where the two conflict, the Addendum controls, with one exception: the Program Requirements may add obligations or make them more specific, provided they do not reduce what the customer (the approved organization) owes under the Addendum.

Which rules bind a given product or service depends on its Offering Approval. That approval identifies the type of Program Offering, the Program Models and the Access Tiers, and the customer must meet and maintain every requirement that corresponds to them. An offering approved under more than one type takes on the rules for each type. Anthropic may update the requirements, and each version states its own effective date. A prior version keeps applying during any transition period provided under Section 9(b) of the Addendum, unless the update notice says otherwise.

One layer is common to all Program Offerings. Each must satisfy the "Cyber Verification Program Security Requirements" in the Cyber Verification Program Addendum for the access tier at which the Program Model is made available, along with any additional written security requirements that Anthropic provides for any other Program Model.

The access tier also divides Constrained Offerings into two classes. A Defensive Constrained Offering makes a Program Model available at the Defense Access tier. An Offensive Constrained Offering makes one available above that tier, at Red Team Access or Specialized Access. Offensive offerings carry further requirements that depend on the product, which Anthropic delivers in writing before issuing an Offering Approval.